**Claude's voice chat keeps picking up the people next to me at the café. Any fix?**

Switch voice mode from hands-free to push-to-talk. Hands-free mode, the default in Claude's voice mode, listens continuously and works best in quiet surroundings. In push-to-talk mode you hold a button while you speak and let go when you're finished, which gives you more control over when Claude is listening. That makes it the more reliable option on busy streets, in crowded rooms, or with other people talking nearby, as in your café. It's also the mode to pick whenever Claude struggles to tell your voice apart from background sounds.